Omar designs a dashboard for a data-migration service exposed through the Model Context Protocol (MCP). He wants alerts when a job finishes, fails, passes a major stage or needs a person's answer, and he is looking for prior thinking on how the protocol might deliver them.

SEP-1686, the MCP tasks proposal created 2025-10-20, sketched this idea as push notifications, under future work only. It suggested that servers could inform clients when a task:

- completes or fails
- reaches a milestone or significant state transition
- requires input, complementing the `input_required` status

Delivery could use webhook-style mechanisms or persistent notification channels, depending on transport capabilities, with task IDs letting clients match notifications to outstanding tasks. The accepted design itself focused on client-driven polling. Omar can use the sketch for planning, but the current MCP specification is authoritative on what he can build.